Two preparations come before creating a bucket for customer-owned storage, the Enterprise Frontier Safeguards (beta) feature that keeps Sealed Safety Data in your own cloud account. One is an empty folder for the CloudFormation or Terraform setup file that the Claude Console supplies, since Terraform would load any other `.tf` file saved beside it. The other is confirming that your terminal is working in the AWS account meant for the Amazon S3 bucket, which this command shows:

```bash
aws sts get-caller-identity
```